During code review at a real-estate listing generator, a teammate spots a constant holding a per-token price for the Claude model the product uses. The author says he typed it from memory and is fairly sure it is right.

Fairly sure does not qualify. For Claude API cost work, Anthropic's Pricing page is the authority on per-model rates and on multipliers such as those for cache writes and cache reads. A remembered rate, for any model, is not a source for a dollar amount in a cost report or in code. The author should fetch the Pricing page before writing the constant, take the value from it, cite the page beside the figure, and note when it was fetched. If the fetch fails, his report should say so rather than quietly keep the remembered number.